To let members ask again for a blocked directory connector from the command line, set `ANTHROPIC_API_KEY` to an Admin API key that has the `write:connector_requests` scope, set `DIRECTORY_CONNECTOR_ID` to the connector's `mcpd_` directory ID, and run:

```bash
curl https://api.anthropic.com/v1/organizations/connector_request_blocks/$DIRECTORY_CONNECTOR_ID \
    -X DELETE \
    -H 'anthropic-version: 2026-10-21' \
    -H 'anthropic-beta: ce-connectors-2026-09-16' \
    -H "Authorization: Bearer $ANTHROPIC_API_KEY"
```

This curl command calls the Claude API's Delete Connector Request Block endpoint. The `anthropic-beta` header is required because the Connectors API is in beta, and that API is restricted to Claude Enterprise organizations without HIPAA readiness enabled.